To see the text Claude typed into Claude Desktop's iOS Simulator, or a URL without redaction, look at Claude Code's tool result event, which carries the tool's arguments once this variable is set:

```bash
export OTEL_LOG_TOOL_DETAILS=1
```

Leaving the variable unset does not remove the details that Claude Desktop attaches to the simulator's own OpenTelemetry event, `claude_code.host.mobile_simulator.action`, available from Claude Code v2.1.213. Those string-valued attributes show up either way, and their keys all begin with `sdk_host.`.